Signing in to an Enterprise Admin Console organization points Claude Code at the organization's provider, but a developer can still lack working credentials for that cloud provider. Claude Code reports the gap with a message for the cloud involved. There are versions for Google Cloud and Azure, and on AWS the wording is `Could not load AWS credentials`.